An untrusted corporate certificate authority (CA) and an expired or revoked Claude login each lead to an error in Claude Code that states the fix. For the CA, the in-session message points to `NODE_EXTRA_CA_CERTS`, one example of SSL certificate and proxy connection errors giving the error code and the remedy. For the login, when it prevents a cloud session from being created, the message says to run `/login`. These clearer errors arrived in version 2.1.273.